A teacher at a design school is comparing layout tools for a class on furnishing small spaces. For each tool, he wants to tell his students how its output comes about, and in particular whether a model that generates media produces the plan.

For the Interior Design AI plugin in the Claude marketplace, the listing answers this in one sentence: "Room plans composed without a generative media model." According to that listing, the plugin turns a room brief into a finished top-down furniture plan with a style palette and saves it in the user's MegaScenes library, and no generative media model is used to compose the plan. The teacher can place Interior Design AI among the tools that say they work without such a model, noting for his students that the statement is the listing's own description of the plugin.